IAM roles with fixed names like `anthropic-efs-ingest` rule out Transcripts and Safety Cases for an Enterprise Frontier Safeguards (beta) Amazon S3 bucket, and retrying won't change the refusal. Don't use the setup file to update that bucket's setup. On Claude Platform on AWS, ask your Anthropic account team before you do anything else. The fix is changing to a new bucket and selecting it under both **Sealed Safety Data storage** and **Safety Case and Transcript storage** before saving. If the dialog hands you a file with fixed role names, don't run it; contact the account team.